**I've got an Admin API key already, so I assumed I could use it to look up a service account's workspace membership in the Claude API. Is that not enough?**

No. Admin API keys are not accepted by Get Service Account Workspace Member (`GET /v1/organizations/workspaces/{workspace_id}/service_accounts/{service_account_id}`). What it needs is an OAuth access token with the `org:admin` scope, and there are two ways to obtain one. The first is to log in from the command line and request that scope:

```bash
ant auth login --scope org:admin
```

The second is a workload identity federation (WIF) rule. A token from either route works as long as it has the `org:admin` scope, and you send it as the bearer value in the `Authorization` header.